Months after launching a choir-management app, its developer notices that rehearsal notes uploaded for Claude last season are still stored, even though nobody has asked about them since. The developer had assumed that unused uploads would disappear after a while.

Claude Platform's Files API does not work that way. An uploaded file persists until it is deleted or until its optional expiry is reached. A file uploaded with no expiry simply stays.

The TypeScript SDK (0.119.0 or later, no beta header) offers both routes. An old file can be removed by its ID:

```typescript
await client.files.delete("file_011CNha8iCJcU1wXNR6q4V8w");
```

For future uploads, passing `expires_in_seconds` to `client.files.upload` gives the file an expiry, which can't be changed afterwards. Expiry is not a guaranteed-deletion control. Files that remain useful, such as the choir's handbook, can be left without one.